An app built on the Zoom Video SDK for Web follows what happens in a session by listening for `connection-change`, `user-added`, `user-removed` and `user-updated`. Video changes arrive as `peer-video-state-change`, `video-active-change` and `video-capturing-change`. According to the singleton hierarchy guide in the Zoom plugin, all events, these seven included, are subscribed the same way, by passing the event name and a payload callback to `client.on()`.

```javascript
client.on('user-added', (payload) => { ... });
```